**"The block is bound to a different conversation" as a diagnostic sentence**

"The block is bound to a different conversation" is the sentence that separates two Claude API 400 errors with the same opening, ``Invalid `signature` in `thinking` block``. When the sentence appears, the system prompt, the tool list or an earlier message changed after the thinking block was produced. When it is missing, the signature was tampered with. That second error is always a 400, whatever value `thinking.block_binding.prefix_mismatch_behavior` (beta `thinking-binding-controls-2026-08-01`) holds, so the setting offers no way around it.